`/ticket-triage` is the command that invokes the ticket-triage skill in Anthropic's customer-support plugin. It takes one argument, which can be the text of a ticket, a customer's message or a description of the issue:

```
/ticket-triage <ticket text, customer message, or issue description>
```

One documented example passes the customer's own words in quotation marks:

```
/ticket-triage "I was charged twice for my subscription this month"
```